# Decision Guide: Choosing `fallbacks` for a Request with a Schema

Server-side fallback lets Claude Platform retry a refused request on another model, chosen through the `fallbacks` parameter. This guide covers requests that have a schema, meaning those that use structured outputs or strict tool use.

**Is the feature available?** It is in beta, behind the header `server-side-fallback-2026-07-01`, on two platforms: the Claude API and Claude Models on Google Cloud (Anthropic managed). Supported models are claude-opus-5-6, claude-opus-5-5, claude-opus-5, claude-sonnet-5-6, claude-sonnet-5-5, claude-fable-5-2, claude-fable-5-1, claude-fable-5, claude-mythos-5-2 and claude-mythos-5-1.

**Is the requested model Claude 5.5 or earlier?** Then the value of `fallbacks` determines whether a newer model is reachable.

- With `fallbacks: "default"`, the API passes over models later than Claude 5.5, and the refusal can end up as the final result.
- To reach a model later than Claude 5.5, list it in `fallbacks`. That attempt runs under the listed model's rules, which means that it can, rarely, stop with `schema_enforcement_failed`.

**Does that request include a strict server tool?** When the requested model is Claude 5.5 or earlier, listing a later model alongside a strict server tool produces a 400 error, unless the tool is code execution. Such a request needs a list without the later model.

**Does every fallback model suit the schema?** Whenever the requested or a fallback model is later than Claude 5.5, the API makes no further attempt if it can't enforce the schema on the fallback model. A keyword outside JSON Schema can cause this, and so can exceeding that model's schema limits. Limits are stricter on Claude 5.5 and earlier models, so check them before using such a model as the fallback. The API accepts these requests without complaint at submission. A refusal that follows output that didn't match the schema can also stand. Both cases apply with and without streaming.